**Q: We're building a little tool that moves people in and out of Zoom groups and also shows who runs each group. What OAuth scopes would cover that?**

The granular OAuth scopes reference shipped with the partner-built Zoom plugin in anthropics/knowledge-work-plugins gives four scopes for group membership. Adding members uses `group:write:member`, listing them uses `group:read:list_members`, updating a member uses `group:update:member`, and removing one uses `group:delete:member`. Group admins have separate scopes: "List group admins" uses `group:read:administrator`, and "Delete a group admin" uses `group:delete:administrator`. All six are listed with an `:admin` or `:master` suffix, so the full strings look like `group:read:list_members:admin` or `group:delete:administrator:master`. For your tool, the membership scopes plus `group:read:administrator` match the endpoints you described.